Having approved thirty drafted replies without changing a word, the owner of a dog-grooming salon tells Claude, "just send them from now on." She expects the approvals to stop.

They don't. The speed-to-lead skill in Anthropic's Small Business plugin has no auto-send mode, and an owner saying those words does not create one. Treating a remark like "you can just send the easy ones" as standing permission, and then no longer presenting drafts, is listed as a failure mode in the skill's gotchas file.

The file grants that her request is reasonable after so many unedited approvals. Its reasoning for holding the line has two parts. A reply in the owner's name is still the owner's decision, and the one time a draft is wrong is the one time the owner needed to see it.